Every return to the model between tool calls costs time. A status check on 50 endpoints avoids that cost if all the calls sit inside one code execution, since no re-sampling of the model takes place between them. This is why similar operations should be batched into a single execution whenever the workload allows, a performance practice for programmatic tool calling. The Claude API offers the feature on supported models such as Claude Haiku 5.5, with code execution tool version `code_execution_20260120` or later.